**Messy columns and Claude-generated SQL: what goes in the prompt?**

*Some of our columns are half empty, and a few have known quirks. What should I tell Claude?*

Describe the columns and flag the quirks. The Claude Cookbook guide "Text to SQL with Claude" (September 23, 2024) suggests adding two kinds of context beyond the schema when you ask Claude to turn questions into SQL. The first is **column statistics**, meaning useful facts about each column:

- the percentage of empty values
- the lowest and highest values for number columns
- the most common values for category columns

The second is **data quality notes**, which mention any known issues or special cases in specific columns or tables. Your half-empty columns fit the empty-value statistic, and the quirks belong in the notes.